**The diagrams Claude shows in chat come from textbooks or some vetted database, right? So I can trust them?**

They don't. An inline visual, the diagram, chart or tool that Claude builds inside its answer, is made for your question and is not pulled from a verified source. It can therefore be wrong in ways that a textbook figure usually isn't. Look at it with some skepticism, and check its content against a real reference before treating it as authoritative. The checking helps you study: spotting an error shows that you understand enough to notice one, and being unsure shows where your grasp is shaky. The feature is in beta on all plans, on web and desktop.